# Getting a slot that fits several calendars

Proposed meeting times that avoid existing holds and stay within working hours come from a free/busy check, which reaches only people whose calendars are visible to the user. The invite lands unsent in Outlook's own appointment form with its agenda, subject, and attendees in place, and the user looks it over before sending. Requests such as "Block Thursday afternoon for deep work" belong to the same capability: finding time and creating events in Claude for Outlook. Pro, Max, Team, Enterprise, and third-party platform users can use the add-in, and Free plan users cannot.